Reading her weekly growth update, a yoga studio owner notices a complaint from two months ago quoted near sales figures that cover only last week. She asks why the dates don't line up.

The marketing-monday skill in Anthropic's Small Business plugin uses a different default time window for each of its three parts. The growth pulse, which checks whether the growth engine is working, looks at the last 7 days. Reviews are read over the last 90 days. The competitor watchlist, her saved list of rival businesses, is checked for what has happened since the last run. A two-month-old complaint therefore falls inside the review window, even though the numbers in the pulse reflect only the past week.